**Q: I've written a few async functions with the `@tool` decorator for the workshop repo. How do I group them together?**

Bundle them into a server with `create_sdk_mcp_server`. In anthropics/agent-sdk-workshop, which uses the Python Claude Agent SDK, the pattern is:

```python
my_server = create_sdk_mcp_server(name="...", tools=[...])
```

The `name` argument names the server, and the `tools` list holds your `@tool`-decorated async functions. In this repo the code lives in `02-breakouts/_shared/tool_library.py`, the shared tool library for the breakouts (the exercises where attendees assemble agents from pre-built parts). Bundling is the second of three steps for adding a tool category. Defining the functions comes first, and adding to the `TOOL_CATALOG` dict at the bottom of the file comes last.